**Q: I came across something called "plugin-structure" in Anthropic's plugins repo. What is it?**

It is a skill in plugin-dev, the Plugin Development Toolkit kept in the GitHub repository anthropics/claude-plugins-official. The toolkit helps people build Claude Code plugins, and plugin-structure is one of its seven skills. The other six are hook-development, mcp-integration, plugin-settings, command-development, agent-development and skill-development. The plugin-structure skill gives guidance on Claude Code plugin architecture, on directory layout, and on best practices. The toolkit's own overview summarizes it as "Plugin organization and manifest configuration." Its README lives at `plugins/plugin-dev/skills/plugin-structure/README.md` in that repository.